# Design note: resource keys for stored Claude Compliance API activities

This note covers a table that stores activities from `GET /v1/compliance/activities`, the Claude Compliance API feed, with columns for the resource that each activity concerns. Four activity types shape the column choices.

| Activity type | Resource fields |
|---|---|
| `platform_message_batch_deleted` | `message_batch_id` |
| `platform_oauth_app_client_secret_created` | `oauth_app_id`, `oauth_client_secret_id` |
| `platform_oauth_app_client_secret_revoked` | `oauth_app_id`, `oauth_client_secret_id` |
| `platform_oauth_connection_granted` | `oauth_connection_id`, `oauth_client_id` |

**Batches.** `message_batch_id` looks like `"msgbatch_01HX..."`. The activity means that a call to `DELETE /v1/messages/batches/{message_batch_id}` removed the Message Batch together with its results, so the row refers to a batch that has been deleted.

**Client secrets.** Creation and revocation records share the same pair of fields, so they join on `oauth_client_secret_id` and roll up by `oauth_app_id`, the app's tagged ID. The secret column holds a tagged identifier and never the secret value.

**Connections.** A grant record is written when a member of the organization approves an OAuth app's request to connect. The approval creates a new OAuth connection, and `oauth_connection_id` is its tagged ID, which makes it the natural key for the row.

**Client IDs.** `oauth_client_id` names the app that the connection was granted to, and it needs a plain string column for two reasons. Its format varies: the value is either a tagged ID starting with `clid_` or an untagged UUID, so neither a UUID column type nor a prefix constraint fits. Its owner varies too: a tagged ID may refer to an app registered by another organization, so a mandatory foreign key to the organization's own apps would reject valid rows.